**Compaction and context editing: trimming done by the API**

Compaction and context editing are server-side Claude API features that can handle the trimming of a long conversation. With Claude Fable 5.1 they let the application keep its history append-only, meaning that it adds turns and never alters earlier ones. The alternative to avoid is summarizing older turns in place. That edit fails the prefix check, which passes a thinking block only while everything before it is unchanged, and it invalidates the prompt cache from the changed point onward.